**Microsoft's docs show `https://ai.azure.com/.default` for Foundry. Which scope belongs in the Claude Office add-in manifest?**

For the add-in's keyless, per-user sign-in, use the Cognitive Services scope:

```bash
entra_scope=https://cognitiveservices.azure.com/.default
```

Microsoft's SDK and managed-identity docs do use `https://ai.azure.com/.default`, and a Foundry resource accepts both that audience and `cognitiveservices.azure.com`. The difference lies in the sign-in flow. The `ai.azure.com` scope belongs to the credential-based SDK flow (`DefaultAzureCredential`, `az login`, or a service principal), which doesn't use an app-registration delegated permission. The add-in signs each user in through a delegated flow against your Entra app, which pairs with the Azure Cognitive Services `user_impersonation` permission.